**Q: How many skills come with Anthropic's Investment Banking Plugin, and how are they grouped?**

Nine skills ship with the Investment Banking Plugin in the anthropics/financial-services repository, sorted into three categories:

| Category | Skills |
|---|---|
| Deal Materials | cim-builder, teaser, process-letter, buyer-list, datapack-builder |
| Presentations | strip-profile, pitch-deck |
| Transaction Support | merger-model, deal-tracker |

Deal Materials is the largest category, with five skills, and its cim-builder skill takes its name from the CIM, or Confidential Information Memorandum. Presentations and Transaction Support hold two skills each. The skills are listed separately from the plugin's slash commands, of which there are seven.